A code-review bot's release manager needs a cutover time for his runbook, and his draft says "switch as soon as the first file appears." That is too early.

For a new workspace with Enterprise Frontier Safeguards (EFS, in beta) on Claude Models on Google Cloud (Anthropic managed), the wait is 10 minutes. The clock starts when the first new object arrives under `safeguards-data/slab/` in the organization's folder of the bucket. Until the time is up, the workspace gets test requests and nothing else. Real traffic remains on the existing workspaces.

If the first object lands at 14:02, the earliest cutover is 14:12. This signal doesn't work when another workspace already sends data to the same bucket. In that case the manager asks the Anthropic account team before moving real traffic.